Lena is a backend developer whose little desk pet has just started looking agitated because Claude Code is waiting on a permission prompt. She wants to refuse this one from the gadget and isn't sure which button says no.

On Anthropic's claude-desktop-buddy device, she should press B, the button on the right. The two buttons change meaning with what is on screen:

| | Normal | Pet | Info | Approval |
| --- | --- | --- | --- | --- |
| **A** (front) | next screen | next screen | next screen | **approve** |
| **B** (right) | scroll transcript | next page | next page | **deny** |
| **Hold A** | menu | menu | menu | menu |

During an approval prompt, A approves and B denies. The rest of the time A moves to the next screen, while B scrolls the transcript on the normal screen and turns the page on the Pet and Info screens. Holding A opens the menu in all four cases.